Which saved logins does this laptop have, and how do I change one? A contractor who inherited a pet-adoption matching app asks both questions before touching its Claude API setup. She also plans to add a login for a new workspace by writing its settings first.

In Anthropic's `ant` CLI these saved logins are profiles. `ant profile list` inspects them, and `ant profile set` edits config keys such as `workspace_id`, `base_url` and `organization_id`. Her plan has the order backwards, though: `ant profile set` only edits a profile that already exists and never creates one. Creating a missing profile is done by `ant auth login --profile <name>`.

```sh
ant profile list
ant auth login --profile shelters
ant profile set workspace_id wrkspc_01... --profile shelters
```

An edit leaves already-issued credentials bound as before, so she logs in again under that profile after changing its target.